Kwame, a startup founder, got blunt notes on his last projection: a column heading read "2,024", nobody knew whether revenue was in dollars or millions, and losses were easy to miss. He asks how an agent would format the next version.

The `xlsx` skill in the Excel demo of Anthropic's claude-agent-sdk-demos repository gives Claude required number formats for financial models, and three of them match his notes. Years are formatted as text strings, so the heading reads "2024" and not "2,024". Currency uses the `$#,##0` format, and units must always be specified in headers, as in "Revenue ($mm)". Negative numbers go in parentheses, written (123) rather than -123. When Claude is updating an existing template with its own conventions, the skill says those conventions override these rules.